**Video freezes in a Zoom Video SDK for Windows app**

Frozen video in a Windows app that uses the Zoom Video SDK has one listed cause in the common video issues table of the Zoom plugin's `video-sdk/windows` skill: Windows messages are going unprocessed. To resolve it, the skill says, the app's main loop needs code that handles those messages, known as a message pump. The skill is part of the partner-built Zoom plugin in anthropics/knowledge-work-plugins.